A student named Aiko is building a small web service for a class project and wants Claude, working as an agent in her terminal, to add an "/items" route that returns items. She worries that the new code will break the routes she has already written in `main.py`.

The safe sequence is for Claude to read `main.py` first and edit it second. By reading the contents, Claude understands the file's current structure before it adds the route. This inspection step prevents errors and ensures that the modifications fit properly with the existing code.

Reading a file before writing to it is one form of environment inspection, which means letting Claude observe its environment instead of acting blindly. In Aiko's terminal, the work should appear as two steps in order: a read of `main.py`, followed by the update that adds the "/items" route.